**Six plays with no prerequisites**

Claude Academy's AI-native SDLC (software development lifecycle) playbook has six plays without prerequisites, and any of them can serve as a first play:

- Plan: Capture as intent.md
- Build: Claude Code plan mode as the default starting point
- Build: The CLAUDE.md
- Build: Skills as institutional knowledge
- Test: Give Claude a feedback loop
- Deploy: Hooks as approval gates

These six occupy the top row of the playbook's play dependency graph.